After updating Claude Code, Beth finds several tests for her extension failing, though she changed nothing. Each failing test does an exact comparison on the object that describes where a call came from.

The cause is a change in Claude Code 2.1.333 (November 30, 2026). Beth's extension is a mod, plugin code that makes `$` calls, and the object her tests compare is `next.origin`. That release added `pluginId` to `next.origin` on a mod's own `$` calls, plus `isOfficial` where it applies. Mod tests that compare that origin exactly need the new fields.

Beth updates the expected origin in her tests to include `pluginId`. She adds `isOfficial` only in the cases where it applies, since it isn't present on every origin.